**Pre-launch checklist for a Claude Managed Agents client**

Go through these items before a prototype client for Claude Managed Agents (beta) serves real traffic.

- [ ] **Any blanket approval fits the session.** One prototype pattern waits for `session.status_idle`. When `stop_reason.type` is `requires_action`, it sends `{"type": "user.tool_confirmation", "tool_use_id": event_id, "result": "allow"}` for each ID in `stop_reason.event_ids`, and it stops at `end_turn`. Keep this pattern only if the session has no custom tools (tools that your system runs) and doesn't run in a self-hosted sandbox.

- [ ] **Confirmations don't depend on the idle event.** With workflow runs open, or with async tools (where the agent calls tools from scripts that it writes), a call can wait for you while the session stays `running`. Answer an `agent.tool_use`, `agent.mcp_tool_use`, or `agent.custom_tool_use` event on arrival when its `evaluated_permission` is `ask`.

- [ ] **All three call types have a handler.** A basic loop that matches only `agent.custom_tool_use` never answers confirmations for built-in or MCP tools.

- [ ] **Slow approvals are accounted for.** A call can close while a person is deciding, for instance after an interrupt or a denial from another client. The basic loop runs the tool anyway.

- [ ] **Dropped streams and restarts are covered.** The basic loop handles neither. In Python, TypeScript, or Go, consider the SDK's tool runners, which reconnect for you, or else write the reconnection yourself.

- [ ] **Important files leave the sandbox in time.** Sandbox state expires 30 days after the sandbox is created, and activity doesn't extend that. Where the workflow relies on those files, have the agent write its important artifacts to outputs before then.